**Q: The numbers I need for a report are in a CSV and a PDF, and some background lives in other tools. Can Claude use outside material while I work in Google Docs?**

It can, in two ways. In Claude for Google Workspace, the beta add-on for Docs, Sheets and Slides, you can drop a PDF, CSV or Office file into the sidebar, and Claude reads it alongside the file you have open. That covers your CSV and PDF. For the background stored elsewhere, there are connectors, which pull context from your other tools into the same sidebar.